**Reviewing data flows for Claude Enterprise with CMEK. Can a search query end up somewhere our key doesn't reach?**

It can. Certain searches carry the words a person types in the request URL, and those words might be recorded in logs that sit outside your customer-managed encryption key (CMEK). The searches known to do this include the boxes that look up items such as projects, artifacts, or members by name, both on the web and in the apps. They also include chat search in older mobile apps: Claude for iOS earlier than 1.260916 and Claude for Android earlier than 1.261123. Updating those two apps keeps chat search terms out of the URL.